Boston Consulting Group (BCG) predicted in Anthropic's 2026 State of AI Agents report that more agent-ready infrastructure will emerge, such as remote Model Context Protocol (MCP) servers, making broader ecosystems accessible to agents. It expected the first reliable agent-to-agent workflows to appear in consumer contexts before enterprise deployment. BCG said this increased connectivity will require companies to streamline and integrate their data, design their own agent ecosystems, and implement change programs spanning people, technology and AI.